**A teammate who just started with Claude Code gets fullscreen automatically, while mine still opens the classic way. Neither of us configured anything. What's different?**

Probably the date each of you began. For a session that fetches feature flags from Anthropic, Claude Code starts in fullscreen rendering (a research preview) if you first used Claude Code on or after May 6, 2026. Otherwise it starts in the classic renderer. This default applies only when nothing higher in priority matches, such as a renderer environment variable, a saved `tui` setting, a failed fullscreen start on the machine, iTerm2's `tmux -CC` mode, SSH to Windows, screen reader mode or an attached background session. You can opt in yourself with `/tui fullscreen`.